SK Telecom's Claude-powered customer service solutions saw agent evaluation scores increase from 3.3 to the mid-4s, according to Anthropic's case study on the company. That level met SK Telecom's rigorous standards for service deployment. The case study reports the rise as part of a broader improvement in agent wellbeing and service quality at SK Telecom.